A hotel group's regional trainer, Felix, built a skill for drafting guest replies. His colleagues work with Claude's chat and Cowork combined through one setting, and he wants to know whether the skill ran in conversations or in Cowork sessions on a certain day.

In the Claude organization Analytics API, `AnalyticsSkillChatCoworkUnifiedMetrics` records a skill's use in Chat and Cowork unified on one day, and it keeps the two kinds of use apart. `chat` holds the skill's use in chat conversations, and `sessions` holds its use in Cowork sessions.

Two related objects describe the same halves, both recorded while members had Chat and Cowork unified turned on: `AnalyticsSkillChatCoworkUnifiedChatMetrics` for chat conversations and `AnalyticsSkillChatCoworkUnifiedSessionsMetrics` for Cowork sessions. Felix reads `chat` and `sessions` side by side to answer his question.